**Q: Since the BoldTrail plugin for Claude deals with property alerts, I take it I can also ask it to search listings for a buyer?**

No. Property listing search is not available in the BoldTrail plugin for Claude. What the plugin handles is a contact's property search alerts. You can review the alerts that a contact has, turn them on or off, change them or delete them. You can also get a link to set one up in BoldTrail. For a buyer whose criteria have shifted, Claude can review and change the existing alert through the plugin, but it cannot use the plugin to look up listings that match.